**New-user sign-up worked on the connector test page. Am I done?**

**Answer:** That is one of three paths to check for sign-up from your connector in the signing in with Claude beta:

1. **New user:** Click **Connect**, click **Continue with Claude** in Claude's dialog box, and complete the connection. The pages should match those on your test server.
2. **Returning user:** Log out of your product, go back to the test page, click **Test again**, then **Continue with Claude**, and finish connecting.
3. **Your login page:** Log out once more, click **Test again**, then **Use a different login**. Your login page should appear. Click your Claude sign-in button and complete the connection.

The second and third paths should both land in the same account that the first path created.